**Domain-restricted sharing, VPC Service Controls and EFS setup**

Domain-restricted sharing and VPC Service Controls are Google Cloud controls that can each block the setup of Enterprise Frontier Safeguards (EFS). A platform that uses either one, and plans to offer EFS to its end customers on Claude Models on Google Cloud (Google managed), should talk to its Anthropic account team first. The platform's Google Cloud account team can help as well. EFS is in beta, which Google Cloud calls Preview.